**Why effort reads medium after a move to a 5.6 model**

A Claude Code user who finds effort at medium on Opus 5.6 or Sonnet 5.6 is seeing a change from version 2.1.354. Medium is the starting level on those models, and neither the effort level nor the auto-compact window saved for the 5.5 models is carried across. The `/effort` and `/autocompact` commands set them anew. The model switch itself came from the same release, which shifted account-saved 5.5 picks to 5.6 (on Enterprise, only after an admin allows it) and left model IDs in settings untouched. Returning to Opus 5.5 takes `/model claude-opus-5-5`.